**Q: I was browsing the On-Call Kit repo on GitHub and found an incident thread called INC-2043 about an artifact store problem. That's a made-up example, right?**

Yes. The file `test-fixtures/corpus/threads/INC-2043.md` in Anthropic's repository anthropics/oncall-kit is a test fixture, and its heading says so: "FICTIONAL — test fixture". The responder, the date and the technical details are invented and describe no real outage.

The thread imitates a short incident conversation. A bot announces that an alert is firing, and a responder picks it up and investigates. That person then states a root cause, applies a fix, and marks the incident resolved after metrics return to baseline.